The follow-up prompt in the Claude Cookbook recipe "Build a scheduled repository reviewer" (Claude Agent SDK for Python, published August 26, 2026) sets what each recurring review pays attention to. The recipe's agent gives a repository one full baseline review, and every later run resumes the previous session and sends the follow-up prompt. Customizing the reviewer means pointing that prompt at whatever the review should track. The recipe names three examples: new dependencies, breaking API changes, and TODO debt.